**Three agents in one session all use `xlsx`. Does that burn three slots of the skill limit? What is the limit, anyway?**

It uses one slot. Claude Managed Agents (beta) allows up to 500 skills per session, and the count is the deduplicated set across every agent in that session. A skill shared by several agents is counted once, while distinct skills from all the agents add up toward the same 500.

Skills are attached when you create an agent, through its `skills` array (`Skills` in C# and Go), but the limit applies at the session level. Staying under 500 doesn't make extra skills free: mounting more of them lengthens the time the session's sandbox takes to start, so give each agent only the skills its task needs.